**What qualifies as a progress update on Claude Opus 5.6 and two Sonnet models**

A progress update (Claude API beta) is a between-tool-call note returned in a `thinking` block, but on three models only some notes take that form. Claude Opus 5.6, Claude Sonnet 5.6 and Claude Sonnet 5.5 sort by length. Notes that go beyond a sentence or two become progress updates. Remarks shorter than that are left in ordinary `text` blocks, so a client for these models finds Claude's commentary in both block types.